**I cloned anthropics/devcontainer-features and want to read the part that sets up Claude Code. I'm guessing that's under `src/claude-code`, with the tests kept somewhere else?**

Your guess is correct. The README of anthropics/devcontainer-features lists two locations in its contents:

- `src/claude-code` holds the Claude Code CLI feature, which is the Dev Container Feature that installs the Claude Code command-line tool.
- `test` holds the automated tests for that feature.

So open `src/claude-code` to read the feature, and look in the separate `test` directory to see how it is checked.